**Vetoing or triggering a resume, clear, branch or rewind**

A Claude Code mod, meaning extension code in a plugin, can block `/resume`, `/clear`, `/branch` or `/rewind` by vetoing the event those commands raise, named `session.load`. It can also perform those four actions itself, between turns, by calling `$.session.load`. Authors with wildcard hooks should note that `*` and `session.*` started receiving this event in version 2.1.333, dated November 30, 2026, which introduced both features.